**Five mistaken assumptions about self-hosted Managed Agents sandboxes**

Claude Managed Agents is a beta feature (header `managed-agents-2026-04-01`) that can run an agent's tools in a sandbox you host, served by a worker process you operate. These beliefs about that setup are wrong.

**"Anthropic vets my image."** It neither inspects nor verifies it. Image quality and runtime hardening are yours: run as a non-root user, make the root filesystem read-only, and drop Linux capabilities you don't need.

**"Managed Agents comes with Zero Data Retention."** Managed Agents is not eligible for ZDR. The single exception is self-hosted Managed Agents under Legacy ZDR. A session is a stateful resource, and its transcript persists until you delete it.

**"`ANTHROPIC_ENVIRONMENT_KEY` opens everything."** That environment service key is refused by the memory store endpoints. Memory store access needs the per-session `secret` (`Secret` in C# and Go) carried on the work item.

**"A `read_only` memory store can't be altered in my sandbox."** The setting guards against upload. The worker's `write` and `edit` tools decline to write under the store's directory, nothing from that directory is uploaded, and the memory store endpoints turn away writes made with the session's `secret`. The local copy is still open to commands run through the `bash` tool, and to custom tools or MCP servers that you serve from the sandbox, because those run with the worker's permissions.

**"Turning off `bash` closes that gap by itself."** It is half of the fix. To stop local changes, disable `bash` for the agent and also make sure it has no custom tool or MCP server that writes to the sandbox's filesystem.